**Q: Nested JSON is a pain to query. Putting every field straight on the measurement record is still valid Allotrope Simple Model, isn't it?**

It isn't. The field classification guide in the Bio-Research plugin's instrument-data-to-allotrope skill marks nested document structure as critical and names this exact habit, "flattening", as a common mistake. Flattening means placing fields directly on measurement documents when they should be wrapped in nested structures. The guide says it breaks schema compliance and loses semantic context in the Allotrope Simple Model (ASM). It marks this record as wrong, because the sample and location identifiers belong inside a `sample document`:

```json
{
  "measurement identifier": "TEST_001",
  "sample identifier": "Sample_A",
  "location identifier": "A1",
  "absorbance": {"value": 0.5, "unit": "(unitless)"}
}
```